Refreshing regularly doesn't keep a customer linked forever. In Claude Platform Linked billing (beta), each refresh trades the refresh token for a fresh pair of tokens, and it has to happen before the access token expires, at most 1 hour after issue. The outer deadline doesn't move, though. Counted from the original code exchange, 1 year is the maximum life of the refresh token, and the customer has to be linked again ahead of that expiry.